**Q: In Claude's Elastic Cloud Serverless plugin, all the workflow tools start with `platform_workflows_`, correct?**

That's mistaken. The Elastic Cloud Serverless plugin for Claude does have seven tools prefixed `platform_workflows_`, but five more workflow tools sit under the `platform_core_` prefix:

```
platform_core_generate_workflow
platform_core_execute_workflow
platform_core_resume_workflow_execution
platform_core_get_workflow_execution_status
platform_core_list_workflow_executions
```

Their names refer to generating a workflow, executing one, resuming an execution, getting an execution's status and listing executions. Anyone filtering the plugin's tool list by the `platform_workflows_` prefix alone would miss these five. Orchestrating workflows is one of the capabilities that the plugin's Claude marketplace listing names.